Every few minutes during use, and at the moment the app quits, Claude Desktop transmits usage counts to Anthropic, as long as the organization's third-party (Desktop 3P) deployment has reporting switched on. The data is associated with a person: each submission is linked to the user's Claude account, and Anthropic holds the counts for the organization. These submissions are the usage reports behind usage analytics in the Enterprise Admin Console.